Server tools are tools that the Claude API executes on its own side, and the web fetch tool is one of them. While the request is being handled, the API retrieves the webpage or PDF and inserts the result into the conversation. The application runs nothing for the fetch and returns no `tool_result` for it. There is one exception in timing: when Claude places web fetch and a client tool (one the application runs) in the same group of parallel tool calls, the fetch is held until the client `tool_result` blocks are sent back.